**Found `set -a` wrapped around an `ant` command in our team's runbook. I'm shaky on shell. Can I trim it out?**

Keep it. The line loads an Anthropic CLI profile's credential so that a Claude API SDK script can use it:

```sh
set -a; eval "$(ant auth print-credentials --env)"; set +a
python my_script.py
```

`ant auth print-credentials --env` prints bare `KEY=value` lines with no `export`. `set -a` auto-exports those variables so that child processes such as `python my_script.py` receive them, and `set +a` ends that. The output sets `ANTHROPIC_AUTH_TOKEN`, which the SDK picks up, plus `ANTHROPIC_BASE_URL` if the profile has one.

Two cautions apply. The token is short-lived and isn't refreshed automatically once it is in the variable. An `ANTHROPIC_API_KEY` that is also set wins over the token, so unset it before the `eval`.